A video game studio runs an agent that writes character dialogue. The developer wants a dropdown that lets writers pick another model or persona, and first plans to apply the choice in the middle of a conversation.

Claude Managed Agents limits what can change at that point. Among the agent-configuration fields, only `tools` and `mcp_servers` can change after a session (one stateful interaction with an agent) is created. Running with a `model`, `system`, or `skills` different from the agent's values calls for the `agent_with_overrides` form at create time.

So the dropdown belongs on the screen that starts a session. With the Python SDK's beta client:

```python
session = client.beta.sessions.create(
    agent={
        "type": "agent_with_overrides",
        "id": agent.id,
        "model": "claude-opus-5-6",
        "system": "You write dialogue for a pirate captain.",
    },
    environment_id=environment_id,
)
```

Each value replaces the agent's own in full, for that session only.